**Q: I run wet-lab experiments and have barely touched a chatbot. I assumed the Claude Academy science course was for bioinformatics people who already code. Am I wrong?**

Yes, that assumption is mistaken. AI Fluency for Scientists (beta) on Claude Academy is written for working scientists in the life sciences, and it names three kinds: bench, computational and clinical. Bench scientists like you are part of the intended audience, and no AI experience is needed to start. The lessons are short, between 2 and 7 minutes each, so they can fit between lab tasks. Most of them are hands-on exercises that you carry out in Claude.